**Why some Claude Code settings have no effect from the console**

An administrator who pastes the contents of a `managed-settings.json` file into the Enterprise Admin Console may see only part of it take effect. The format is accepted, yet Claude Code honors a fixed set of keys from that location. Choosing a model with `model`, granting permissions with `permissions.allow`, or setting `permissions.defaultMode`, `forceLoginOrgUUID`, `requiredMinimumVersion`, or `cleanupPeriodDays` does nothing there. Neither does relaxing a limit with a value such as `disableWorkflows: false`. These limits belong to the JSON field on the console's **Claude Code** page.